**I've been writing Claude Code plugin commands for a bit, and I assumed that using one of my plugin's skills meant adding some special frontmatter field. Is that how it works?**

That field isn't needed in the example from the plugin-dev command-development skill. There, a slash command invokes a plugin skill by naming it in the prompt text. The `document-api.md` example has only `description` and `argument-hint` in its frontmatter, and its body names the skill and lists what it should ensure:

```markdown
Use the api-documentation-standards skill to ensure:
- **OpenAPI compliance** - Follow OpenAPI 3.0 specification
- **Consistent formatting** - Use plugin's documentation style
- **Complete coverage** - Document all endpoints and schemas
- **Example quality** - Provide realistic usage examples
- **Error documentation** - Cover all error scenarios
```

Those five requirements cover OpenAPI 3.0 compliance, the plugin's formatting style, every endpoint and schema, realistic examples and all error scenarios.